**Nested `.claude/` directories and name collisions in Claude Code**

Nested `.claude/` directories got a precedence rule in Claude Code 2.1.178 (June 15, 2026). When names collide, the agent, workflow or output style closest to the working directory wins. The same release changed where workflows are stored: a save at project scope began targeting the closest existing `.claude/workflows/` directory.